Permission to list workspaces on Claude Platform on AWS cannot be granted through a statement whose resource is `arn:aws:aws-external-anthropic:*:*:workspace/*`. A workspace ARN does nothing for an action that operates at account scope, and listing workspaces is such an action. The working form is an Allow statement with `"Resource": "*"` that names `aws-external-anthropic:ListWorkspaces`.